**Porting an attachment helper from chat to an agent**

A bakery-supply wholesaler has a helper that attaches stored price lists, product photos and datasets to chat requests. The team is adding a Managed Agents workflow and plans to reuse the helper unchanged.

The stored files carry over, because Claude Platform's Files API is available on every model and works with both the Messages API and Managed Agents. The blocks that accept a `file_id` are not the same, though:

| API | Blocks that take a `file_id` |
| --- | --- |
| Messages API | `document`, `image`, `container_upload` |
| Managed Agents `user.message` event | `image`, `document` |

The helper's `container_upload` branch has no counterpart in a `user.message` event. In Managed Agents, uploaded files can instead be mounted in the session's sandbox as session resources, which appear read-only under `/mnt/session/uploads`. In either API, the file type must match the block type.